A storage layer that returns old `thinking` blocks out of order, or loses one from the middle of the sequence, produces a history that the Claude API rejects on preserved-thinking models such as Claude Fable 5.1. Diffing the captured requests with the Python script `prefix_diff.py` flags both faults, and it flags summarized messages left unremoved in the same way. In each case the output shows the `!` chain line, printed as `CHAIN-BREAK` and counted in the exit status.